**Several Enterprise Frontier Safeguards rules start with "On Claude Platform." Is that an umbrella name for everywhere I can run Claude, including AWS and Google Cloud?**

No, it's narrower than that. In the terminology of Enterprise Frontier Safeguards (EFS, in beta), "Claude Platform" means the Claude API, set up in the Claude Console. The other places where you can use Claude go by their own names, such as Claude Platform on AWS, Claude Models on Google Cloud (Anthropic managed), and Amazon Bedrock.

The distinction changes what applies to you. For example, customer-owned storage (a bucket in your own cloud account) can be Amazon S3 or Google Cloud Storage on Claude Platform, but on Claude Platform on AWS it's Amazon S3.